**Suspension of MCP webhook delivery**

Suspension, shown as `deliveryStatus.active: false`, is a step that an MCP server MAY take under SEP-3415 (MCP Events Extension, 2026-10-05) after repeated webhook failures. The threshold is defined by the server. As implementation guidance, it should rest on a sustained failure rate over a meaningful sample and not on a fixed failure count. One example is a failure rate above 95% over a rolling 60-minute window with a minimum of 100 delivery attempts.